# How to keep Claude Code's resource use down on a large codebase

Claude Code is designed to work with most development environments, but processing a large codebase can take significant CPU or memory. These steps cover routine upkeep and what to do when a memory warning appears.

## Routine steps

1. Run `/compact` regularly. It summarizes the conversation to reduce the size of the context.
2. Close Claude Code and start it again between major tasks.
3. Consider listing large build directories in your `.gitignore` file.

## If `/compact` declines to run

You may get this reply:

```text
Not enough messages to compact.
```

It means that the conversation doesn't have enough turns to summarize. A full context doesn't rule this out. One large paste can fill the context while the conversation is still too short for compaction.

## If the critical memory usage warning appears

Claude Code displays this warning once the heap memory of a session goes past 2.5GB. There are two ways to release memory.

**Restart and resume.** Exit Claude Code, then run this in your shell:

```bash
claude --continue
```

The conversation picks up again in a fresh process, and the memory is freed.

**Compact in place.** Running `/compact` also frees memory, provided that you are not using fullscreen rendering. With fullscreen rendering, use the restart route above.

The warning disappears when memory use falls back under 2.5GB.